**Q: What memory tools can an agent have in Claude Managed Agents on Amazon Bedrock? I need the exact names.**

There are seven. In the Managed Agents API on Amazon Bedrock, the type that identifies a memory tool is `BetaManagedAgentsMemoryToolName`, and it takes these string values:

- `memory_list`
- `memory_read`
- `memory_search`
- `memory_write`
- `memory_str_replace`
- `memory_append`
- `memory_delete`

You use these identifiers in the `name` field of a memory tool's configuration. The `type` field of that configuration draws on the same seven values and matches `name`. The first three tools in the list read, and the remaining four write.